HubSpot's internal benchmarks used a battery of engineering tasks taken from real HubSpot work. By the company's account, Claude consistently needed the least human intervention to reach finished solutions. Francesco Signoretti, Engineering Lead on HubSpot's Developer Experience AI team, said of Claude Code that it "did a superior job compared to some of the other tools we were developing or trying" on the real problems HubSpot staff handled day to day.